# How to look up a vault credential with curl on the Claude API

This procedure reads one credential stored in a vault through the Claude API's beta Retrieve a Credential endpoint, calling `api.anthropic.com` directly.

**Step 1: collect the two identifiers.** The URL needs `vault_id`, the string that identifies the vault holding the credential, and `credential_id`, the string that uniquely identifies the credential you want. Put them in the shell variables `VAULT_ID` and `CREDENTIAL_ID`, and put your API key in `ANTHROPIC_API_KEY`.

**Step 2: send the request.**

```bash
curl https://api.anthropic.com/v1/vaults/$VAULT_ID/credentials/$CREDENTIAL_ID \
    -H 'anthropic-version: 2026-10-21' \
    -H 'anthropic-beta: managed-agents-2026-04-01' \
    -H "Authorization: Bearer $ANTHROPIC_API_KEY"
```

The command pairs the beta header `anthropic-beta: managed-agents-2026-04-01` with `anthropic-version: 2026-10-21`, and it passes the API key as a bearer token in the `Authorization` header.

**Step 3: check that you fetched the credential you meant.** Three parts of a 200 response help here, shown in this excerpt from Anthropic's example:

```json
{
  "auth": {
    "mcp_server_url": "https://example-server.modelcontextprotocol.io/sse",
    "type": "static_bearer"
  },
  "metadata": {
    "environment": "production"
  },
  "display_name": "Example credential"
}
```

The `display_name` holds the name "Example credential". The `metadata` object contains one key-value pair, `"environment": "production"`. Inside `auth` are the type `static_bearer` and the URL of an MCP server. No token value appears there, because the Claude API never returns sensitive credential fields in a response.